"Shrink the history whenever it gets big, but never twice in a row" is the rule a technical writer wants for her Ruby documentation auditor. She was about to add a flag variable to remember that a summary had just happened.

No flag is needed with the Anthropic Ruby SDK's beta tool runner. Compaction, from the `compact-2026-09-04` beta, replaces the conversation's messages with a summary, and a token threshold can trigger it:

```ruby
runner = client.beta.messages.tool_runner(
  model: "claude-sonnet-5-6",
  max_tokens: 1024,
  betas: ["compact-2026-09-04"],
  messages: [{role: "user", content: "Find every page that mentions rate limits."}],
  tools: [search_docs]
)

runner.each_message do |message|
  runner.compact_before_next_turn if message.usage.input_tokens > 100_000
end
```

The block also receives the compaction response. Calling `#compact_before_next_turn` while handling that message does nothing, so the threshold does not compact twice. The `betas` entry is required because the runner does not add it.